`IMeetingVideoController`, `IMeetingAudioController` and `IMeetingShareController` are the Zoom Meeting SDK's cross-platform controllers for media, according to the Zoom plugin's singleton hierarchy guide. The video controller, returned by `GetMeetingVideoController()`, covers video on/off, spotlight, pin and virtual background. The audio controller, from `GetMeetingAudioController()`, covers mute/unmute, VoIP and audio device selection. The share controller, from `GetMeetingShareController()`, covers screen and app sharing along with share settings. A controller here is a singleton object that groups one feature domain.